**Q:** Debugging resume on two Linux SSH hosts. In Claude Desktop's `main.log`, the `[SSH] Whether conversations on <host> may be resumed here:` line ends in `other_provider` for one and `wider_list_in_force` for the other. Aren't those the same thing?

**A:** They describe different situations. With `other_provider`, Claude Code on that host names a provider that isn't Amazon Bedrock, as seen when it's started through the host's launcher if one exists. With `wider_list_in_force`, the issue is the host's managed settings: their `allowedProviders` list contains more than `bedrock` and `mantle`. The first is about the provider Claude Code names, and the second is about the providers the list permits. These results apply to Linux and macOS hosts.